The call card is what the `call-list` skill in Anthropic's Small Business plugin produces for each selected lead. It lists who to call, the state of the deal, the latest activity, talking points and a single-sentence goal, in this layout:

```
{Rank}. {Contact Name} — {Company}
Deal: {currency code} {amount} | Stage: {stage} | Last contact: {X days ago}
Signal: {most recent activity}

TALKING POINTS
• {point from email/deal context}
• {point from email/deal context}
• {open question to ask}

GOAL FOR THIS CALL: {one sentence — advance to next stage / re-engage / close}
```

Two talking points come from email or deal context; the third is an open question.